**Testing a position against strong opposition before a debate**

Someone with a debate coming up may want to try out their arguments, hear real pushback and learn right away how well each response held up. Claude can serve that need by researching the opposing side in depth and packaging the results as an interactive tool for rehearsal. The result is an artifact called a debate practice simulator.